`tab_id`, `state_changes`, and `left_click` keep their snake_case spelling in the TypeScript SDK's beta browser toolset for Claude. The SDK's options and helper fields use camelCase: `urlPolicy`, `browserState`, `runToolsEagerly`, and `mediaType` on a screenshot result. Both styles can appear in one line of a driver, the class that operates the browser:

```typescript
return { data: await this.backend.pngBase64(input.tab_id), mediaType: "image/png" };
```

The input field is read as `input.tab_id`, while the result field is written `mediaType`.